A platform engineer has blocked force-pushes in the Claude Code session that handles his team's main repository. A second session on the same machine has looser rules. He wonders whether the first Claude, once blocked, could ask the second to do the push for it.

In Claude Code's cross-session messaging, which lets one session's Claude send text to another, permission boundaries stay per-session. On the sending side, Claude is instructed never to ask another session for an action that was denied or blocked in its own session, or that its own permission settings would block. It is told to route that work back to the user, so the blocked push should return to the engineer. On the receiving side, that session's own permission prompts and rules still apply to anything a message asks for.